A wedding planner drafts a surprise-party itinerary as a web page for the couple's relatives. She wants only the people she has given a password to open it, she would like some figures on how the page is used, and her planning material already lives in Notion and Dropbox.

The Send plugin for Claude, which publishes HTML created in Claude as a sharable link, covers these points according to its marketplace listing. The listing says a user can password protect what is published and can get analytics. It also says Send can be used with Notion, Dropbox, Figma and Drive.

Both of her storage tools appear among those four. She would create the itinerary in Claude, publish it with Send, turn to password protection to restrict access, and consult the analytics afterwards.